Suppose an agent has run a task on Claude Platform and you have taken no step to remove the transcript. It is still stored, and it stays stored up to the moment you delete it. This persistence comes from the kind of resource in which the work runs: in the Claude Managed Agents beta, tasks run in a session, and a session is a stateful resource.